**Truncation or compaction under a vague label**

History-shortening code does not always get a precise name in the Claude API's preserved thinking diagnosis, and a request containing several edits may not either. The kind still says `blocks_removed` or `blocks_replaced`, and `prefix_diff.py` still attributes the change, printing `messages[i..j] removed` or `replaced by 1 message(s)`. Check the same code as for truncation and compaction, such as sliding windows and summarizers, and use the same remedies. The pattern word shown in this situation is `unknown`.